A property-management platform uses Claude Managed Agents, currently in beta, to triage maintenance requests. Agent and session calls work, but every call under `client.beta.memory_stores.*` comes back with a 400 error. The developer finds a shared helper that adds the same option to all beta SDK calls:

```
betas: ["managed-agents-2026-04-01"]
```

That helper is the cause. The Anthropic SDK already sets `agent-memory-2026-07-22` on memory store calls, so the helper produces a request with two headers. Sending both `managed-agents-2026-04-01` and `agent-memory-2026-07-22` on a memory store request returns a 400, because the memory header replaces the general one on those endpoints.

The fix is to stop adding `managed-agents-2026-04-01` to memory store calls and let the SDK send `agent-memory-2026-07-22` alone. The agent and session calls need no help either, as the SDK sets their header automatically.